**Finding a company's funding, location and founders**

A Claude user researching a startup may want to see its funding, where it is located, who founded it and what network connections it has. Those four items are what one Claude marketplace listing on claude.com says its detailed company profiles include. The listing is Harmonic, whose tagline is "Discover, research, and enrich companies and people."